The `file:` actions, such as `file:get` and `file:attach`, are the authorization actions for the Files API on a self-hosted Claude Managed Agents server. They matter to deployments that use their own authorization service, because that service needs rules for them. The Files API is in preview on self-hosted servers and lets clients give files to an agent and download the files that the agent writes.